**Q: I embedded a Zoom meeting in my web page and my own header and sidebar are fighting with it. Is the meeting supposed to fill the whole screen?**

If you are using Client View, yes. Client View is the full-page Zoom UI in the Zoom Meeting SDK for web, and it takes over the entire page. The `build-zoom-meeting-sdk-app` skill, part of the partner-built Zoom plugin in the anthropics/knowledge-work-plugins repository, lists this among its critical web notes. Its advice is to hide your own app's UI when the meeting starts, so the page belongs to Zoom's interface. The SDK's other web option, Component View, works differently: it embeds the meeting inside a div.